**`config.py` in the Agent SDK workshop's guided demo**

`config.py` is the only file a learner edits in the guided demo of Anthropic's Agent SDK workshop (`anthropics/agent-sdk-workshop`). This Python file holds three boolean switches, which are flipped one at a time:

- `ENABLE_TOOLS` lets the agent look things up.
- `ENABLE_SUBAGENTS` makes the agent delegate to specialists.
- `ENABLE_MEMORY` lets the agent remember between runs.

Besides the three switches, the file also contains stretch goals.